A newly hired in-house lawyer at a software company opens her inbox to find a customer's contract about handling personal data, and she wants it checked against the positions her own team already holds. Anthropic's GitHub repository anthropics/claude-for-legal contains a tool for this: the dpa-review skill in the privacy-legal plugin, also called the Privacy Counsel Plugin. The skill reviews a Data Processing Agreement (DPA) against the team's own DPA playbook, which records what the team will and won't agree to. It detects whether her organization is the processor (a customer sent its DPA) or the controller (the DPA is with a vendor), then applies the matching half of the playbook. Like every output of the plugin, the result is a draft for attorney review and not a legal conclusion.